`clearParticipant`, `clearImage` and `clearWebView` are the Zoom Apps SDK methods that remove drawn elements in Layers API immersive mode. `clearParticipant` takes a `participantUUID`. `clearImage` takes the `imageId` returned in the `drawImage` response. `clearWebView` takes no parameters, which the Zoom plugin's immersive-mode guide attributes to TypeDoc v0.16.36.

```javascript
await zoomSdk.clearParticipant({ participantUUID: 'uuid' });
await zoomSdk.clearImage({ imageId: 'id-from-drawImage-response' });
await zoomSdk.clearWebView();  // No params per TypeDoc v0.16.36
```